**Reference sheet: security and student data in Claude for Teachers**

Claude for Teachers is Anthropic's educator-only offering for US K-12 schools and districts. Its protections fall into technical controls, commitments on student data, and one decision that Anthropic leaves to the school.

| Area | Control |
|---|---|
| Data at rest | AES-256 encryption |
| Data in transit | TLS 1.2 or better |
| System access | Multi-factor authentication on every system holding the data, with access limited to staff who need it |
| Independent testing | Annual third-party audits and penetration testing |
| Certifications | SOC 2 among others, available at Anthropic's Trust Center |
| New subprocessors (other parties that process the data) | Advance notice, with 15 days to object |
| District audits | Once a year, covering Anthropic's controls |

**Commitments on student data.** Providing the service is the only purpose for which Anthropic uses student data. Selling it, sharing it, advertising or marketing with it, and profiling a student are all excluded, as is collecting it directly from students. A parent's or student's request about their information goes to the teacher or district to handle, and Anthropic helps them respond.

**The decision left to the school.** The product provides a FERPA-configured setting for processing student data (FERPA is the US student-records privacy law), but that setting does not grant permission. School or district policy decides whether identifiable student information may be used in Claude for Teachers, and how. Teachers on individual accounts who lack school or district authorization to make that decision should not enter identifiable student information.